An IT administrator gets a question from Lena in operations. Lena has moved from messaging Claude one-to-one in Slack to a channel with only her and Claude in it, and she wants to know whether it still uses her personal tools and her seat.

It does not, because the two surfaces of Claude Tag run on different accounts. A direct message uses her own claude.ai connectors and bills to her seat. Her own channel runs with the connections an admin set for that channel, and its usage bills to the organization.

The channel also offers two things for standing work. What Claude learns there accumulates as channel memory, which later threads build on, whereas a direct message sits outside channel and workspace memory. Routines, meaning scheduled work, can also post in the channel on a schedule.